# Retrospective: why the nightly evaluation job lost Claude API access after a workspace change

**Background.** Our nightly job authenticates with Workload Identity Federation, which exchanges a JWT from our identity provider for a short-lived Anthropic access token. A federation rule (`fdrl_...`) decides which JWTs qualify and which service account (`svac_...`) the token acts as. The rule had been enabled for the default workspace only.

**The change.** To separate evaluation traffic, we created an Evals workspace and enabled the same rule for it too. A federated token is scoped to exactly one workspace and follows that workspace's rate limits and usage attribution, as an API key does, so moving the job would move its usage.

**First failure.** The exchange failed that night. With one enabled workspace, the token had been scoped to it without any extra input. A rule enabled for several workspaces, or for all of them, requires the exchange request to set `workspace_id` to one of them. We set it to Evals.

**Second failure.** The exchange failed again. A service account is automatically a member of the organization's default workspace and of no other, and an exchange fails when the account is not a member of the token's workspace. Adding the account to Evals fixed the job.

**An idea we dropped.** Someone suggested a second, Evals-only rule, expecting Anthropic to choose it when the JWT matched. Anthropic evaluates rules by ID and performs no implicit rule search. The request names the rule, and the JWT must pass every matcher configured on that rule, so the job's request would have needed editing anyway.

**Action item.** Workspace changes now list rule enablement, `workspace_id`, and service account membership together. The membership step also covers service account keys scoped to the organization.